**Q: I build retrieval pipelines for research teams. Which Claude version did FutureHouse single out for orchestration, and what was the reasoning?**

It was Claude 3.7. Skarlinski of FutureHouse, the nonprofit behind a set of Claude-powered scientific agents, said, "Claude 3.7 is an excellent model for orchestration." The reason given was contextual understanding. Skarlinski highlighted how the model processed complex scientific literature while staying aware of important metadata, such as citation counts and journal quality. According to Skarlinski, this contextual reasoning "significantly improves our final outputs" compared to other approaches. In Anthropic's case study on FutureHouse, this was the second of three capabilities behind the choice of Claude, alongside recognizing uncertainty and transparent reasoning.